Access Transparency logs a `cmek_preserve` activity whenever Anthropic preserves specific Claude Platform content beyond the standard retention window. This happens only in rare cases. One example is a safety review that confirms severely harmful content which must be retained for an ongoing investigation. Preservation is itself a logged action that the customer can see, and the activity is written to the organization's Compliance API Activity Feed.